Every morning Ines, a site reliability engineer, has Claude Code follow the same written routine for reviewing overnight logs. She knows in advance which tools the routine uses and wants to approve them ahead of time, together with the instructions themselves. She also wants to describe the routine clearly when she writes it up.

Her routine fits a Claude Code skill, meaning guidance written once in a SKILL.md file that Claude Code reads automatically when a request matches. The setting for her first wish is `allowed-tools`, which a skill uses to pre-approve tools. For the second, she needs an effective skill description. The Claude Academy course "Introduction to agent skills" teaches the two together: writing effective skill descriptions and pre-approving tools with `allowed-tools`.